**Thinking, the context window and prompt caching**

Thinking, the Claude feature for reasoning before an answer, counts against the context window and interacts with prompt caching. Some changes invalidate the prompt cache, so lost cache hits are one of the problems to watch for with thinking. A cache breakpoint can't be placed on a thinking block in a Claude API request. Doing so returns a 400 error:

```text
messages.{i}.content.{j}.thinking.cache_control: Extra inputs are not permitted
```

Put `cache_control` on a later block, and the thinking before it is cached along with that block.